# What Is Sent and What Is Read

A request to the Claude API can be viewed in two ways: as the content your code sent, and as the content Claude actually read. For models with preserved thinking, such as Claude Fable 5.2, the prefix check decides whether a returned thinking block is still valid, and it works from the first view.

That choice settles the status of two context features. Context editing and compaction at a token threshold alter only what Claude reads, so neither ever counts as a change. On-demand compaction falls outside this rule, because it has separate conditions that kept thinking must meet to stay valid.

Threshold compaction also shortens the comparison. After a threshold compaction block appears, the API compares `system`, `tools`, and the messages from that block onward. Async tools add two items to the list: every tool call that was still running at the compaction block, and that call's last result before the block.

Fetched content is the exception to "what you sent." When a file is passed by URL, the API compares the content it fetched. On the Claude API, an MCP tool list is treated the same way. An unchanged URL therefore doesn't settle the result; the fetched content does.

In all of these cases the subject of the check is content alone. Sessions, IDs, and users aren't examined. Suppose a document assistant on Claude Fable 5.2 copies a compacted conversation into two branches so that two people can continue it separately. Each branch carries the same content ahead of its thinking blocks, so both pass, as would a brand-new request with that content.